Propper, the e-signature plugin in the Claude marketplace, lists these skills among its contents:

- agreement-starter-pack
- agreement-workflows
- build-gen-template
- compare-contract-versions
- embed-signing-in-your-app
- extract-contract-dates

Each one handles a different part of agreement work. They are listed alongside the Propper connector, which connects to `mcp.propper.ai`.